Henrik maintains a Zoom meeting tool for an international research group. He has three open questions: what language options exist when transcription connects, how much keep-alive slack the media connection has, and whether he can follow one person's camera.

A note dated March 2026 in the Realtime Media Streams (RTMS) quickstart of the Zoom plugin for Claude addressed all three. It said that transcript handshakes supported `src_language` plus `enable_lid`. It put the media socket's keep-alive tolerance at about 65 seconds. It also said that RTMS supported one selected participant camera stream at a time, via `VIDEO_SINGLE_INDIVIDUAL_STREAM` together with `VIDEO_SUBSCRIPTION_REQ`.

Henrik records these as the state described in March 2026. He treats 65 seconds as approximate, and he plans his camera feature around a single selected participant at any moment, since that was the stated limit.